To let Claude Tag help in a Slack channel with guests while withholding whatever the workspace and organization would pass down, set `How should Claude work in channels with guests` to `Channel only`. Claude Tag then works without memory or skills and runs in the standard environment rather than the one configured for the scope. What remains is the channel's instructions, its connections and its directly attached access bundles, all active with guests present, so review those bundles before guests arrive. The value applies only where `Claude Tag version` is `New`.